**`AnalyticsUserGroupBy` and `AnalyticsUserActivity` (Claude Analytics API)**

`AnalyticsUserGroupBy` is the type in the Claude API's organization Analytics group that names a dimension to group user activity by. It has exactly one value:

```
AnalyticsUserGroupBy = "rbac_group_id"
```

`AnalyticsUserActivity` is the object that holds per-user activity data for a given day. Other grouping types are wider. For example, `AnalyticsSkillGroupBy` accepts `"product"`, `"rbac_group_id"` or `"user_id"`.